**Q: Quick sanity check before I write one validator for every Anthropic token: Claude Tag and Claude Managed Agents send the same kind of thing, right?**

They don't. In Claude Managed Agents, a workload authorization grant (a beta feature, available by request) is a short-lived JSON Web Token (JWT) that identifies an agent and the organization it belongs to. Its format is based on the Workload Authorization Grant draft specification, draft-carleton-workload-authz-grant, at https://datatracker.ietf.org/doc/draft-carleton-workload-authz-grant/.

Claude Tag's tokens use a different format, and they fail the checks that an authorization server runs on Claude Managed Agents grants. Accepting Claude Tag tokens is a separate setup, described at https://claude.com/docs/claude-tag/admins/federated-access/authorization-server.